# Questions and Answers on Zoom RTMS Setup

The answers below follow the `zoom-rtms` skill, a reference within the partner-built Zoom plugin for Claude in the `anthropics/knowledge-work-plugins` repository. RTMS stands for Realtime Media Streams, Zoom's service for live media data.

**Does a Video SDK project authenticate with an OAuth Client ID?**
No. It uses the SDK Key and SDK Secret of a Video SDK App, created at marketplace.zoom.us through Develop and Build App. That app adds two events, `session.rtms_started` and `session.rtms_stopped`.

**Must every General App request webinar scopes?**
Only apps that use webinars need them. Those apps add `webinar:read:webinar_audio`, `webinar:read:webinar_video`, `webinar:read:webinar_transcript` and `webinar:read:webinar_chat`.

**Which environment variables apply without the SDK?**
A manual implementation uses `ZOOM_CLIENT_ID`, `ZOOM_CLIENT_SECRET` and `ZOOM_SECRET_TOKEN`. The last one is the webhook token, which serves for webhook validation.

**Where is the SDK, and is there a quickstart for my language?**
The main SDK repository is `zoom/rtms`, and the C++ SDK lives in `zoom/rtms-sdk-cpp`. JavaScript developers have `zoom/rtms-quickstart-js` and Python developers have `zoom/rtms-quickstart-py`. RTMSManager, boilerplates and AI samples are in `zoom/rtms-samples`.

**Is there an example of transcription or a meeting assistant?**
For Whisper transcription, see `videosdk-rtms-transcribe-audio`. Two meeting assistants are also listed: `rtms-meeting-assistant-starter-kit`, an AI assistant with summaries, and `arlo-meeting-assistant`, a production assistant with a database.